**Sending a tool's entry with no policy versus not sending the entry at all: same result?**

They differ. When you send a toolset to Claude Managed Agents on Amazon Bedrock (beta), each per-tool entry in `configs` (C#, Go: `Configs`) is handled according to what the request contains.

An entry sent without a policy is saved with the policy that the toolset has in that same request. If the toolset says `always_ask`, the entry is stored with `always_ask`, and it keeps that value when you later read it and send it back.

An entry that you omit is dropped. Its tool then follows the toolset's settings, and that includes whether the tool is enabled, so omitting an entry that disabled a tool can turn the tool on.